**What the Claude API leaves unchecked in browser use calls**

The Claude API passes browser use tool (`browser_toolset_20260801`) calls to your application without filtering the URLs Claude opens. Refusing `javascript:`, `file:`, `data:`, `chrome:`, and every other scheme outside `http` and `https` therefore falls to your executor, the code that runs those calls. The input bounds and output conventions of each member tool are handled similarly: they're stated to Claude but not enforced by the API. The executor has to apply the conventions and validate inputs, including whether coordinates fit the viewport.